**Which type describes a telemetry destination's trace settings in the Claude API?**

That type is `BetaTelemetryDestinationTraces`. In the Claude API's beta Telemetry Destinations endpoints, a telemetry destination is an OpenTelemetry destination registered for an organization, and `BetaTelemetryDestinationTraces` is the object holding that destination's settings for the traces it receives. It has a close sibling with a longer name, `BetaTelemetryDestinationTracesParams`, which describes the same trace settings in the form that a create or update request sets them. When you want the destination's own trace settings rather than the request form, `BetaTelemetryDestinationTraces` is the one.